**Q: I was planning to fill my bitmaps with `SetPixel` when turning Zoom Video SDK frames into images for WinForms. That's the recommended way, isn't it?**

It isn't the approach the Zoom plugin's Windows UI integration guide (anthropics/knowledge-work-plugins) takes. The guide uses `LockBits`, which locks the bitmap for direct memory access, and says this is 100x faster than `SetPixel`. Its `ConvertYUVToBitmap` method creates a `Bitmap` with `PixelFormat::Format24bppRgb`, locks it with `ImageLockMode::WriteOnly`, writes pixels through the `Scan0` pointer, and calls `UnlockBits` before returning.

```cpp
Bitmap^ bitmap = gcnew Bitmap(width, height, PixelFormat::Format24bppRgb);
BitmapData^ data = bitmap->LockBits(rect, ImageLockMode::WriteOnly, ...);
unsigned char* rgbPtr = (unsigned char*)data->Scan0.ToPointer();
// pixel loop writes through rgbPtr
bitmap->UnlockBits(data);
return bitmap;
```

The `...` stands for arguments the guide omits.